Submissions for a film festival close at midnight, when a job removes the intake tools from the programmers' Slack channel. Several conversations with Claude will still be open, and the developer has drafted a bot message to tell Claude about the removal.

Claude Tag already sends that notice. The intake tools are a Bundle, a named set of access with optional instructions. When a Bundle is detached from a channel or workspace, Claude Tag tells the sessions running there that their access changed. The notice has a limit: those sessions might still keep the Bundle's plugins and instructions, so the developer should not count on open conversations dropping them at midnight. Detaching also removes only one attachment, and another one, such as an attachment on the workspace, keeps the access in place. The Claude Tag API behind the job is in beta, for Claude Enterprise organizations only.